**The Call Logs tag and its account-level endpoints**

Call Logs is a Zoom Phone API tag with 15 operations, and it covers two families of endpoints: call history and call logs. Each family has an account-level GET. The Phone API reference in the partner-built Zoom plugin (Anthropic's knowledge-work-plugins repository) lists `accountCallHistory` as the operation that gets the account's call history and `accountCallLogs` as the one that gets the account's call logs.

```
GET /phone/call_history   accountCallHistory
GET /phone/call_logs      accountCallLogs
```